What does a PHP application see when the Claude API answers with a 4xx or 5xx status? The Anthropic PHP SDK throws an exception. The same thing happens when no connection to the API can be made at all. The specific class varies, but in both cases it descends from one parent, which lets a single handler catch connection failures and error responses together. That parent is `Anthropic\Core\Exceptions\APIException`.